**Smallest working Claude request in Python**

*I'm brand new to this. What does a minimal call to Claude look like in Python, and does the message have to be plain text?*

With the Anthropic Python SDK, create a client and call the Messages API through `messages.create`:

```python
import anthropic

message = anthropic.Anthropic().messages.create(
    model="claude-opus-5-6",
    max_tokens=1024,
    messages=[{"role": "user", "content": "Hello, Claude"}],
)
print(message)
```

This request names the model (Claude Opus 5.6), sets `max_tokens` to 1024, and passes a `messages` list with one `user` message.

The message's `content` here is a string, but that isn't the only form. In a request, `content` accepts either a string or an array of blocks. An earlier response's `content` array, sent back in an `assistant` message, is one case of the array form.